**Q: I'm skeptical that tacking a few rules onto a prompt changes much. Has anyone measured it with Claude?**

Yes. Claude Academy's Claude with Amazon Bedrock course tested a prompt asking for a one-day meal plan for an athlete with dietary restrictions. The baseline prompt, which had no guidelines, received an evaluation score of 3.92. After quality guidelines were added (a numbered list of qualities the output should have), the score rose to 7.86, more than double the baseline.

The added list had six items, among them "Include accurate daily calorie amount," "Specify when to eat each meal" and "List all portion sizes in grams." The 3.92 and 7.86 scores are the results for that particular meal plan test.